**I was taught that a judge is the "serious" way to grade, so I planned one for every case in my Claude app's eval, date parsing and apology emails alike. Overkill?**

For the dates, yes. The rule is to pick the cheapest grading method that genuinely measures what you care about. A parsed date is a constrained output, so a programmatic check such as exact match measures it, and that check is deterministic and free.

The rule has a limit, and your apology emails show it. Whether an email sounds sincere needs judgment, and cost shouldn't push you toward a programmatic check for a property like that. A substring test would be brittle on prose with many valid phrasings. Keep the judge for the emails and let code grade the dates.